Each quarter, an operations manager at a design agency copies by hand the names of the outside services that colleagues can use inside Claude. She would prefer one terminal command.

List Connectors in the Claude API does this. A Connector is a remote MCP server that the organization has added for its members, and the endpoint returns the most recently added first:

```bash
curl https://api.anthropic.com/v1/organizations/connectors \
    -H 'anthropic-version: 2026-10-21' \
    -H 'anthropic-beta: ce-connectors-2026-09-16' \
    -H "Authorization: Bearer $ANTHROPIC_API_KEY"
```

The key is an Admin API key with the `read:connectors` or `read:org_audit` scope, or a Compliance Access Key with `read:compliance_org_data`, a scope accepted only while the Compliance API is enabled. The Connectors API is in beta and available to Claude Enterprise organizations only. It is not available to Claude Platform (Claude Console) organizations or to organizations with HIPAA readiness enabled.